Extensions, ad blockers and privacy filters can interfere with a Zoom Team Chat app's requests in the browser. Validating with curl first, retrying in an Incognito window, and briefly turning blockers off for the host are the checks that the partner-built Zoom plugin's Team Chat runbook recommends. They apply when the browser reports `ERR_BLOCKED_BY_CLIENT`, an error that the runbook says usually has one of those tools as its cause.